**Q: I live in the terminal. Can I set up a recurring cloud job for Claude Code without opening a browser?**

Yes. Run `/schedule` in a Claude Code CLI session, or its alias `/routines`, to create a cloud scheduled task (research preview) through conversation. You can also put the description on the same line, for a recurring task or a one-off:

```text
/schedule daily PR review at 9am
```

```text
/schedule clean up feature flag in one week
```

Claude walks through the same information that the web dialog collects, then saves the task to your account. Check the reply: if Claude says you need to authenticate, or that it can't connect to your remote claude.ai account, no task was created.